Compaction on the Claude API is an edit made on the server: it summarizes the conversation and continues from there. How much it saves depends on how long the session runs. Of the runs measured for Anthropic's platform docs, the long one saw its bill fall by roughly a third, and the short one saved nothing. These figures are directional, not guarantees.